`kid`, in the header of an agent identity token from self-hosted Claude Managed Agents, identifies the key that verifies the token's signature. The receiver, an MCP server or gateway, looks for the key with the matching ID in the published key set at `<issuer>/.well-known/jwks.json`. If the Managed Agents server sets `jwks_uri`, the key set is at that URL instead. An RSA key uses the `RS256` algorithm. A request should be accepted only when the signature verifies under that key.